**What does an MCP Maintainer actually do besides merging PRs?**

*I maintain other open source projects and want to know the workload before I pursue this.*

SEP-2148 (the Model Context Protocol Contributor Ladder, created 2026-01-15) gives Maintainers operational ownership of their area's health, such as test stability and keeping documentation current, plus release processes and milestone planning for their scope. They review escalated decisions in a timely way, participate actively in governance discussions and on GitHub issues and Discord, and mentor Members while developing future Maintainers. There is outward-facing work too: representing MCP externally when appropriate, and engaging the area's ecosystem and stakeholders to understand real-world usage and represent community needs. Maintainers also make sure proposals reaching Core Maintainers are refined, well considered and mindful of ecosystem-wide impact.